**I'm using structured output with Claude in Java and want to stream too. Do I have to glue the JSON together and deserialize it myself at the end?**

No. The Claude Java SDK's `MessageAccumulator`, which builds the final message from streaming events, can return a typed message for structured output. Feed it the events as usual, then pass your target class to `message`. With a class named `BookList`, it looks like this:

```java
MessageAccumulator accumulator = MessageAccumulator.create();
try (StreamResponse<RawMessageStreamEvent> streamResponse = client.messages().createStreaming(params)) {
    streamResponse.stream().forEach(accumulator::accumulate);
}
var message = accumulator.message(BookList.class);
```

Here `params` stands for your structured output request. The two forms differ in their result: `accumulator.message()` with no argument gives a `Message`, while `accumulator.message(BookList.class)` gives the typed message.